**Q: My MCP server just returns an empty `contents` list when a resource doesn't exist. No errors for the client to deal with, which seems friendlier. That's fine, right?**

It isn't. SEP-2164, the Final Model Context Protocol proposal created on 2026-01-28, states that servers MUST NOT return an empty `contents` array for a non-existent resource. The trouble is ambiguity. A client that receives an empty array cannot tell whether the resource exists and has no content, or whether there is no such resource at all.

For the missing case, return a JSON-RPC error with code `-32602` (Invalid Params), and preferably include the missing `uri` in the error's `data` field. SEP-2164 captures the accepted design, and the current MCP specification holds the authoritative requirements.